**Which model staff see first behind the company gateway**

Yusuf administers the Claude apps gateway for an architecture firm and relies on the list of models that ships with it. One department's policy allows no Opus 4.6. He is updating the onboarding sheet and needs to state which model those employees meet when they open Claude Desktop.

The answer changed with Claude Code 2.1.332 (November 25, 2026). That release changed the gateway's built-in model list so that Sonnet 5.5 replaced Sonnet 4.5 as its second model. Where a policy allows no Opus 4.6, Claude Desktop starts on Sonnet 5.5.

For the department under that policy, Yusuf's sheet should name Sonnet 5.5 as the starting model. Any line describing Sonnet 4.5 as the second entry of the built-in list describes the gateway before this release and needs correcting.